Omar maintains tooling for a translation agency. His rule compares the target with `/org/repo` and a domain name written in non-Latin letters, and it never matches.

He is writing a request hook for Claude Code's self-hosted Agent Proxy, the executable named `request` that reads each covered request on standard input. The first line carries the target in absolute form, with scheme, host, and port:

```
GET https://git.example.com:443/org/repo/info/refs?service=git-upload-pack HTTP/1.1
```

The host is lowercase and has no trailing dot, and an international name comes in punycode, beginning with `xn--`. Omar rewrites the rule to expect the scheme, the punycode name, and the port. He can match on query values too, because the query has its real values, including parameters that are redacted in the checks the proxy sends to Anthropic.